# Worked Example: A Bug Fix with the Ralph Loop Plugin

The help command of Ralph Loop, a Claude Code plugin for iterative development, illustrates an interactive bug fix with this invocation:

```
/ralph-loop "Fix the token refresh logic in auth.ts. Output <promise>FIXED</promise> when all tests pass." --completion-promise "FIXED" --max-iterations 10
```

**Reading the command.** The prompt names the task, and it also states the promise: output `<promise>FIXED</promise>` once all tests pass. Both options are set, with `FIXED` as the completion phrase and 10 as the iteration maximum.

**One iteration.** Claude receives the prompt, works on the task by modifying files, and tries to exit. A stop hook, the plugin component that intercepts exits, catches the attempt and delivers the identical prompt again. Claude then finds its previous work in the files and improves on it.

**What carries over.** The prompt holds no record of progress, since it stays the same. Progress persists in the files and the git history, where Claude sees its earlier attempts. This is the sense in which the loop is self-referential; Claude's output is not piped back in as input, and Claude is not in conversation with itself.

**What the user sees.** In the help command's account, the loop attempts fixes, runs tests, sees failures and iterates on the solution, all in the current session.

**How it ends.** The stop hook looks for a `<promise>` tag as the sign of completion. A Ralph loop with neither that tag nor a `--max-iterations` limit runs infinitely, and this example provides for both.